A two-person studio makes a tool that turns architects' site notes into punch lists with the Claude API. Its biggest customer already has a Claude organization and asks why the studio resells usage at a guessed flat rate.

Linked billing removes the reselling. Anthropic launched it in beta on November 17, 2026, with the beta header `user-profiles-billing-2026-10-01`. It let a developer's customers pay for the Claude usage in the developer's app through their own Claude organization. The customer also stayed in control: in the Claude Console, it could set a spend cap for the app or unlink the app.

One condition decides whether this customer qualifies. Linked billing worked for customers whose organization pays Anthropic directly for API usage, so the studio should confirm that before dropping the flat rate for the account.